The stateless design of the Claude API leaves the job of remembering a conversation to the caller. Nothing from one request is carried into the next, so a multi-turn chat written with the Claude TypeScript SDK keeps its own list of earlier `user` and `assistant` turns and sends all of them in the `messages` parameter every time it calls `client.messages.create`. One exception exists: an application that uses a message thread does not need to resend the full history on each call.